# Decision guide: Finding law, skills or counsel through Claude's legal connectors

Anthropic's article "Claude for the legal industry" lists MCP connectors that link Claude to legal software. The need at hand points to the connector.

**When the question crosses borders,** Legal Data Hunter fits. It opens a corpus of 31M+ documents from 160+ jurisdictions, covering EU consolidated law, case law from supreme and constitutional courts, and official doctrine.

**When case law must be easy to verify,** Midpage connects Claude to a case law database in which everything is hyperlinked to real sources.

**When the focus is a US state trial court,** Trellis supplies dockets, rulings, verdicts and filings for judge and opposing-counsel analytics and motion drafting. Anthropic's article calls it the largest state trial-court dataset in the US.

**When the task runs from drafting through validation,** the Thomson Reuters connector links Claude to CoCounsel Legal. The article describes it as a fiduciary-grade system for end-to-end drafting, research, review and validation across all major practice areas. It is grounded in Westlaw primary law, Practical Law guidance, KeyCite and the user's own documents, with transparent and verifiable outputs.

**When a practitioner-written skill is wanted,** Lawve AI offers a curated library of legal AI skills, searchable from inside Claude. Its authors are practicing lawyers, in-house counsel and legal technologists.

**When peers or outside counsel are needed,** The L Suite has two connectors with different audiences. Lloyd lets The L Suite members connect Claude with the Braintrust member platform. TopCounsel helps any in-house counsel find outside counsel for a specific matter, using The L Suite's proprietary dataset and ranking algorithm.